**I'm building an ordinary video call window with the Zoom Video SDK on Windows and don't want to deal with pixels myself. What should I use?**

Use the Canvas API, the path where the SDK does the rendering. Call `GetVideoCanvas()` on an `IZoomVideoSDKUser` to get an `IZoomVideoSDKCanvas`, then call `subscribeWithView(HWND, aspect, resolution)` with your window handle. The SDK then renders directly to that window.

```cpp
IZoomVideoSDKCanvas* canvas = user->GetVideoCanvas();
canvas->subscribeWithView(hwnd, aspect, resolution);
```

The singleton hierarchy guide in the Zoom plugin from anthropics/knowledge-work-plugins lists three advantages for this path: best quality, no CPU overhead and automatic scaling. It names standard video conferencing UI as the case the Canvas API is meant for.